When an answer about a PDF is a computed number, checking it involves both the formula and the values that went into it. CiteLLM, a connector that can be added to Claude, states that it displays both. In the words of its Claude marketplace listing: "Calculated figures show their formula, with each input highlighted."